**The HIPAA Compliance checkmark in Claude**

The checkmark in the HIPAA Compliance section of Claude organization settings confirms that an Enterprise organization has been configured to process protected health information (PHI) through Claude in accordance with HIPAA. If the checkmark isn't there, the organization isn't enabled. Enabling HIPAA alone still doesn't bring Claude Code or Cowork under the Business Associate Agreement (BAA); the Primary Owner must apply a separate HIPAA configuration for those.